Some support issues need engineering or product attention. For those cases, the Customer Support plugin in the Claude marketplace puts together an escalation package that holds full context, steps to reproduce the issue and its business impact. The result is called an escalation brief, and the command that builds one is `/escalate`.

```
/escalate
```